**Holding back tech debt in a million-line codebase**

Record numbers of pull requests meant that Block's systems were piling up tech debt faster than ever, Bradley Axen said in October 2026. In response, agents went over an entire codebase daily or weekly, asking, "How's it going in here? What do we need to clean up and consolidate?" Axen, who leads AI capabilities at Block, ranked this upkeep of roughly a million lines of code alongside migrations of several thousand pull requests, with one model orchestrating the whole system, as the two hardest problems Block had handed to Claude Fable 5.